**Our workloads live in GovCloud. Can the Enterprise Frontier Safeguards bucket go there as well?**

GovCloud (US) won't work, and neither will China or another separate part of AWS. The Enterprise Frontier Safeguards (EFS) Terraform file supports only standard AWS regions, and elsewhere the apply stops with nothing created. The same happens if the bucket name is already taken, in your account or anyone else's.

The bucket and its KMS key are created in the region that `AWS_REGION` sets. If that differs from the `region` variable, the apply stops. If the bucket's region differs from the one entered in the Claude Console, "Test setup" fails. Use us-east-1, which Anthropic recommends, unless the Console's command names another region.